Ben's Python support agent now shows which tool Claude has chosen, but employees see `lookup_project_status` on the screen and ask what it means. He wants readable wording without scattering conditions through his loop.

A simple pattern for streamed tool calls on the Messages API has two parts. The first is a small dict that maps each tool's name to words for the user:

```python
STATUS = {
    "lookup_project_status": "Looking up project...",
}
```

The second is a function that Ben writes himself, such as `on_status`, which shows a string as the status line, the one line of text displayed while the user waits.

When a `content_block_start` event arrives for a block of type `tool_use`, his code takes the tool's `name`, looks it up in `STATUS`, and passes the result to `on_status`. The employee then reads "Looking up project..." on the screen.